**Can an organization policy pin every new workspace to one particular bucket, or only demand "some" customer-owned storage?**

Either is possible. The Enterprise Frontier Safeguards (EFS, in beta) policy for new workspaces on Claude Platform can require customer-owned storage, meaning your own bucket, or it can name a specific bucket. Keys work the same way: require a customer-managed key, which you create in your own key management service, or name the exact key. The policy can also require that Anthropic Human Review is on or that it's off, a choice found under **Who reviews flagged cases?** in the Claude Console. Add the bucket or register the key before requiring it, or no one can create a workspace that keeps Sealed Safety Data (encrypted prompts, responses, and model reasoning).